During technical rehearsals, a stage manager builds lighting cue sheets with a chat tool. Once older history is condensed, the developer wants the latest cue changes kept verbatim, along with a reminder of the theater's numbering format, before Claude answers again.

By default, threshold compaction (beta, Claude Messages API, header `compact-2026-01-12`) summarizes and continues in a single response, leaving no moment to intervene. The option `pause_after_compaction` creates that moment. It is `false` unless switched on, shown here in Python:

```python
context_management={
    "edits": [{"type": "compact_20260112", "pause_after_compaction": True}]
}
```

The API then halts after generating the summary. The application can add content blocks, such as preserved recent messages or instruction-oriented messages, before sending the next request. A pause can also arrive with no summary written, in which case the original messages have to be kept.